A shopper contacts a store's support chat for the second time this month. The earlier order problem was settled, yet the assistant knows nothing about it, and she has to explain everything again.

According to Clara Park, a Sendbird software engineer working on Delight.ai's customer support agents, this is common: in Anthropic's case study she said most agents in the market still begin each conversation from zero. She listed memory among the directions Delight.ai is pursuing next. In her view, an agent should already know a returning customer's history and what has been resolved before the new conversation starts. Park described the change as "the shift from a support interaction to a relationship with the brand."